**`FORCE_AUTOUPDATE_PLUGINS`**

`FORCE_AUTOUPDATE_PLUGINS=1`, set in the environment of a Claude Code self-hosted runner, lets plugins auto-update while the Claude Code binary stays pinned to its version. Without it, plugin marketplaces on these runners don't auto-update, just as the binary inside sessions doesn't. Self-hosted environments are in public beta on Team and Enterprise plans.

```
FORCE_AUTOUPDATE_PLUGINS=1
```